Tomás volunteers for a food bank's website, where contributors ask for help by mentioning @claude in comments. He wants to move that simple setup to the new version without changing what it does.

For a basic interactive workflow, meaning one driven by @claude mentions, the Claude Code Action migration guide makes three edits for v1.0. The step points at `@v1` instead of `@beta`. The `mode: "tag"` line is removed, since the mode is now auto-detected. The old inputs `max_turns`, `custom_instructions` and `allowed_tools` move into a multi-line `claude_args: |` block with one flag per line:

```yaml
- uses: anthropics/claude-code-action@v1
  with:
    anthropic_api_key: ${{ secrets.ANTHROPIC_API_KEY }}
    claude_args: |
      --max-turns 10
      --append-system-prompt "Follow our coding standards"
      --allowedTools Edit,Read,Write
```

There is no `prompt` input in this example. Providing one would put the action in automation mode, which runs without waiting for a mention.